Trail descriptions on a hiking website are supposed to follow house rules about wording and layout. The site's developer assumes that Claude cannot check its own drafts, because his project contains nothing to run, only a written guide that the editors keep.

That guide is enough. An Agent Skill is a set of instructions in `SKILL.md` that Claude loads when relevant, and it can include a validation loop without any code. A reference document such as `STYLE_GUIDE.md` takes the place of a script as the "validator". Claude performs the check by reading the guide and comparing the draft against it.

```markdown
1. Draft the trail description following STYLE_GUIDE.md
2. Compare the draft with STYLE_GUIDE.md
3. If issues are found, revise and compare again
4. Only proceed when all requirements are met
```

The loop has the same shape as a scripted one: check, fix, and check again.